**What's the scope difference between pulling Zoom Phone call logs for a whole account and pulling them for one user?**

Both sets use the `phone:read:list_call_logs` family of OAuth scopes, but the user endpoints have one extra option. According to the granular scopes reference in the partner-built Zoom plugin (anthropics/knowledge-work-plugins), Get account's call history and Get account's call logs take `phone:read:list_call_logs:admin` or `phone:read:list_call_logs:master`.

Four user endpoints list those two scopes plus the unsuffixed `phone:read:list_call_logs`:

- Get user's call history
- Get user's call logs
- Sync user's call history
- Sync user's call logs

The account endpoints do not list the unsuffixed form.